Some latency changes to a Claude API workload are trades that give something up in exchange for speed, and a reader of a measured, eval-based search's report needs to see what is surrendered. The same reader needs to know which route produced a lever's measurement. Both pieces of information are written in the lever's row of the options table, after the option, what it moves, its status and its result, in the column titled Note.